Blast Radius is a Claude Code mod that holds risky shell commands and reports their effect first, and three of those commands discard local git work. For `git reset --hard`, the mod shows the files with uncommitted changes, taken from `git status --porcelain`, together with the output of `git diff --shortstat`. For `git checkout -- .` and for `git restore .`, it shows the files that have unstaged changes. The user then chooses Proceed or Cancel.